Independent filmmakers use an agent that searches the web for festival deadlines. Its developer is about to turn on a beta for long-running turns and plans to leave the existing continue-after-a-halt code untouched. That code simply sends Claude's partial reply back.

The plan is risky. The beta is Resumable Messages on the Claude Messages API, which lets one turn span several requests, and the halt is `pause_turn`, returned when the loop running server tools such as web search reaches its iteration limit. Sending the assistant content back is the procedure for requests without the beta. When a request enables Resumable Messages, a `pause_turn` response is continued with its resumption token.

A continuation request that enables Resumable Messages and has no token can return a 400 error. The festival agent's handler must therefore pass the token along once the beta is on.